**When cardiologists know the guidelines but not the patients**

Guideline-directed care improves mortality in heart failure, yet it can fail to reach a newly diagnosed patient. That patient may be started on drugs and doses that depart from the latest guidelines, while cardiologists who may be aware of those guidelines, possibly in the same hospital, have no view of whether such patients are treated accordingly. This scenario appears as an example in Anthropic's case study on Qualified Health and the University of Texas System.